While cataloging a podcast archive, an engineer leaves a shell script running all day. It loops over transcripts and uses the `ant` CLI to send each one to the Claude API. Before starting, he fetched an Okta token once and saved it to a file, and he assumes a newer token means restarting the shell.

A restart is unnecessary. The script uses Workload Identity Federation, which exchanges an Okta-issued JWT for a short-lived Anthropic access token. The `ant` CLI rereads the file named by the `ANTHROPIC_IDENTITY_TOKEN_FILE` environment variable on each exchange, so it picks up whatever token the file holds at that moment.

For a long-running shell, he should refresh that file on a timer. A background job calls Okta's `/v1/token` endpoint, takes the `access_token` from the response, and overwrites the file, and the next exchange reads the new token.